**`skills/list` and server instructions: discovery in SEP-2640**

`skills/list` is one of two discovery mechanisms defined by SEP-2640, the Model Context Protocol (MCP) Skills Extension proposal created on 2026-04-23 and preserved as a Final historical record. It enumerates the skills a server serves, where a skill is a directory of workflow instructions containing a `SKILL.md`. Every server that declares the extension implements this method. The second mechanism is optional: a pointer to a skill placed in the server's instructions. Both are layered on a baseline in which any skill can be read directly once its URI is known.